Claude Haiku 5.5 raises both size limits of the Haiku line. Its context window, the number of tokens it can take as input, is 1M, and its max output is 128K tokens. Claude Haiku 4.5, the previous generation, has a 200K context window and 64K max output. That makes the newer model's window five times larger and its output ceiling twice as high. Anthropic continues to serve Claude Haiku 4.5 alongside it.